Did you replace the key that signs workers' tokens at some point after your backup? Then a restore of self-hosted Claude Managed Agents leaves the earlier key in the database. Removing it makes the server generate a new one at startup. Docker Compose operators run this in the old Compose directory:

```bash
echo "DELETE FROM store_config WHERE key = 'worker_token_key';" | docker compose exec -T postgres sh -c 'psql -U "$POSTGRES_USER" -d "$POSTGRES_DB"'
```

Kubernetes operators run the same SQL on `<database>` while connected as `<role>`:

```sql
DELETE FROM store_config WHERE key = 'worker_token_key';
```

The deleted entry is `worker_token_key` in the `store_config` table.